**A user lookup finds nobody called "server"**

A construction firm's estimating assistant runs on a self-hosted Claude Managed Agents server with the `oauth_exchange` credential supplier. The firm's assertion callback, the endpoint that signs a statement for each model gateway token, looks up every requester in the staff directory. It works for estimators who sign in, but it fails for sessions started by an overnight script.

The `principal` object in the callback request identifies the caller that created the session, and it takes two forms. For a single sign-on caller, `issuer` is that caller's `issuer_url` and `subject` is the caller's subject:

```json
{ "issuer": "https://login.example.com/oauth2/default", "subject": "00u1a2b3c4d5e6f7g8h9" }
```

For a session created with the server API key, the value is fixed:

```json
{"issuer": "cma", "subject": "server"}
```

The script uses the server API key, so the callback should recognize that pair and handle it without a directory lookup.